# Choosing a `view` for memory store calls on Amazon Bedrock

Memory store operations in the Claude API beta on Amazon Bedrock return `memory` and `memory_version` objects; a memory version is one recorded change in a memory's history. The optional `view` query parameter, of type `BetaManagedAgentsMemoryView`, decides whether such an object includes its `content`. The default changes with the kind of operation:

| Operation | Default `view` |
|---|---|
| Retrieve | `full` |
| List | `basic` |
| Create | `basic` |
| Update | `basic` |

**You need the content of one known version.** Call Retrieve a Memory Version and leave `view` out, because a retrieve already uses `full`.

**You need only the descriptive fields of one version.** Pass `view=basic` on the retrieve call to override its default.

**You need content for many items.** A list call needs `view=full` stated explicitly. This choice has a limit attached: with `full`, list operations return at most 20 items per page, so plan to work through more than one page when there are more than 20 items.

**You need content back after a write.** Create and update operations start from `basic`, so `full` has to be requested.

**The version was redacted.** No choice of `view` brings back its content. Retrieving a redacted version still succeeds, and the response carries `null` in four fields: `content`, `path`, `content_size_bytes` and `content_sha256`. To learn whether redaction happened, read the version's `redacted_at` field.